`max_content_tokens` is an optional number on `WebFetchTool20250910`, the Claude Messages API web fetch tool with `type: "web_fetch_20250910"`. It sets the maximum number of tokens used by including web page text content in the context, and its minimum is 1. Two caveats apply: the limit is approximate, and it does not apply to binary content such as PDFs.

```
max_content_tokens: optional number or null
minimum: 1
```